A Zoom Video SDK Flutter app that behaves inconsistently following an update may have a wrapper and a native SDK whose versions do not match. That is the cause to look at for this symptom, according to the third branch of the fast decision tree in the Video SDK Flutter 5-Minute Preflight Runbook. The runbook is part of the partner-built Zoom plugin for Claude in the anthropics/knowledge-work-plugins GitHub repository.